**How a local Claude Code conversation stays in sync and survives a network drop**

A terminal, a browser, and a phone can all show the same Claude Code conversation, and the session can reconnect after the network goes down, because a copy of the transcript sits on Anthropic servers. That copy holds the user's messages, Claude's replies, and tool activity, and the Data usage policy governs its retention. Code still runs locally, and files are still accessed locally. This server-side storage happens while Remote Control is connected.